**The mcp-builder documentation library**

The mcp-builder skill in Anthropic's anthropics/skills GitHub repository has a library of reference material that Claude loads as needed while developing an MCP (Model Context Protocol) server. Core MCP documentation is loaded first: the protocol sitemap at `https://modelcontextprotocol.io/sitemap.xml` and the MCP Best Practices guide. SDK documentation is loaded during Phase 1/2. The language-specific implementation guides are for Phase 2, and the Evaluation Guide is for Phase 4.